**Q: We'd like a support role that can look at webhooks on Claude Platform on AWS but change nothing. I count three write permissions: create, update, delete. Did I get them all?**

You are one short. Claude Platform on AWS has four AWS IAM write actions under `/v1/webhooks`, all with the `aws-external-anthropic` prefix:

| Action | Route |
| --- | --- |
| `CreateWebhook` | `POST /v1/webhooks` |
| `UpdateWebhook` | `POST /v1/webhooks/{id}` |
| `DeleteWebhook` | `DELETE /v1/webhooks/{id}` |
| `RotateWebhookSecret` | `POST /v1/webhooks/{id}/regenerate_signing_secret` |

Every webhook write route is blocked only when all four are denied. For viewing, the role needs the two read actions: `ListWebhooks` for `GET /v1/webhooks` and `GetWebhook` for `GET /v1/webhooks/{id}`.